A contractor inherits a wedding-venue booking assistant whose requests all name `claude-opus-5-5`. The venue owner has heard that a newer Opus exists and fears the chat window will go dark before next summer's bookings.

Claude Opus 5.5 still answers requests. Its lifecycle status is "Active (legacy)": available, but no longer the current Opus model. It was released on September 22, 2026, and retirement is set for not sooner than September 22, 2027. That date is an earliest possible point rather than a scheduled shutdown.

The contractor can tell the owner that nothing forces an emergency change, and can also propose the recommended step, which is to consider migrating to Claude Opus 5.6, the current Opus model. Anthropic's "Migrate to Claude Opus 5.6" guide covers what changes when moving from Claude Opus 5.5.